**Q: A coworker sent me a Claude Code plugin as a zip. I have to unpack it into a folder before `--plugin-dir` will load it, right?**

Not since Claude Code 2.1.128. That release made `--plugin-dir` accept `.zip` plugin archives in addition to directories, so you can point the flag straight at the archive.

If the zip is hosted somewhere, the next release gives you another route. Version 2.1.129 added the `--plugin-url <url>` flag, which fetches a plugin `.zip` archive from a URL for the current session:

```bash
claude --plugin-url <url>
```

So `--plugin-dir` handles a directory or a `.zip` archive you already have, while `--plugin-url` downloads the archive, scoped to the session you are starting.